A freelance developer has been given the address of a client's company search service and an access token. Before writing any code, he wants to make one call from his terminal, and he is unsure which HTTP method to use and where the token goes.

The API reference for the enterprise-search skill, in Anthropic's anthropics/claude-tag-plugins repository, gives one rule for all its Glean Client REST API requests. Each is a `POST` with a JSON body, sent to `${GLEAN_BASE_URL}/rest/api/v1/...`. That includes searching and fetching documents, although both only read data. Two headers accompany every call, one carrying the token and one declaring the JSON body:

```bash
curl -sS "${GLEAN_BASE_URL}/rest/api/v1/search" \
  -H "Authorization: Bearer ${GLEAN_API_TOKEN}" \
  -H "Content-Type: application/json" \
  -d '{"query": "vacation policy", "requestOptions": {"facetBucketSize": 10}}'
```

He sets `GLEAN_BASE_URL` to the service address and `GLEAN_API_TOKEN` to the token, and reuses both headers for `/getdocuments` and `/feedback`.